**Pause, hold steady, then grow: handling a 429 after a traffic jump**

Getting Claude API requests to succeed again after a sudden traffic increase triggers a 429 begins with a pause, whose length in seconds comes from `retry-after`. Anthropic's changelog then recommends holding traffic constant at a level where requests go through, and only afterward increasing it gradually. This sequence is the advice for errors caused by a cap on how quickly an organization's token usage on a model can rise, which Anthropic names a ramp limit.